**Reading the error code, message and request ID of a failed call in Java**

To identify a failed request in the Anthropic Java SDK, an application can call `requestId()` and `workspaceId()` on the exception, and to describe the error it can call `errorCode()`, `errorDetails()`, `type()` and `apiMessage()`. All six accessors arrived on 2026-11-04 with version 3.5.0, which also brought new error type values and error details types. The class that carries these methods is `AnthropicServiceException`.